**Does the Google managed offering name Claude Fable 5.2 differently from the Anthropic managed one? We may add Microsoft Foundry later, too.**

One string covers all three. Claude Models on Google Cloud (Anthropic managed), Claude Models on Google Cloud (Google managed), and Claude in Microsoft Foundry each identify Claude Fable 5.2 as `claude-fable-5-2`. Claude Mythos 5.2 follows the same pattern on those three platforms as `claude-mythos-5-2`, although only organizations verified through Anthropic's verification programs can use it. For your Foundry planning, note where the models are hosted: in Microsoft Foundry, both Claude Fable 5.2 and Claude Mythos 5.2 run on Anthropic infrastructure.